**Attaching a PDF or picture to a Bedrock session message**

URLs and file IDs do not work for attachments in Claude Managed Agents session messages on Amazon Bedrock (beta), so the content itself has to be in the request. Pictures go in as base64 within an `image` block. Documents can be text or base64, and PDF is the only format allowed for base64, declared as `application/pdf` in `media_type`. The message below places one in a `document` block:

```json
{
  "type": "user.message",
  "content": [
    {"type": "text", "text": "Summarize this report."},
    {
      "type": "document",
      "source": {"type": "base64", "media_type": "application/pdf", "data": "<base64 data>"}
    }
  ]
}
```